**Smoke-testing `/v1/messages` from a shell script using my Anthropic CLI login. What exactly goes in the auth header?**

Put the OAuth token of your `ant` profile after `Bearer`, using command substitution with the `--access-token` flag:

```sh
curl https://api.anthropic.com/v1/messages \
  -H "Authorization: Bearer $(ant auth print-credentials --access-token)" \
  -H "anthropic-version: 2026-10-21" \
  -H "content-type: application/json" \
  -d '{"model": "claude-opus-5-6", "max_tokens": 1024, "messages": [{"role": "user", "content": "Hello"}]}'
```

That flag is what reduces the output to the bare token. Without it, `ant auth print-credentials` prints the entire credentials JSON, and the shell pastes that whole object into the header. The Claude API request then ends in an empty response or an HTTP/2 protocol error. When a raw HTTP call fails in one of those two ways, check whether `--access-token` was dropped from the header line.